A property maintenance startup is moving its tenant request assistant from the Claude API to a cloud provider and hasn't picked one. The team relies on discounted caching when a refused request is retried on another model, and wants to keep it.

That discount is fallback credit (header `fallback-credit-2026-07-01`), and it is in beta everywhere it is offered: the Claude API, Claude Platform on AWS, Amazon Bedrock, Amazon Bedrock (bedrock-runtime), Microsoft Foundry, and Claude Models on Google Cloud, both Anthropic managed and Google managed.

One detail affects the design. Amazon Bedrock, including bedrock-runtime, and Claude Models on Google Cloud (Google managed) have no workspaces. There, the credit token that comes with a refusal is bound to the caller identity, so the team should send the retry under the identity that made the refused request.